# Five mistaken assumptions about async tools in the Messages API

Async tools let a custom tool call in the Claude Messages API be answered first with a running result (`status: "running"`) and afterwards with late results, which are progress updates or a final result. Each belief below leads to a 400 error.

**"Writing 'still working' in `content` keeps the call open."** Only the `status` field does that. A first result without `status` is final whatever its text says, and the call was never async.

**"Progress updates can go out as fast as they arrive."** Two results for one call need a response from Claude between them. Back-to-back updates fail with `each tool_use must have a single result`. Leaving out a response because it was empty or because `max_tokens` cut it off has the same effect.

**"`is_error: false` is harmless."** Its presence next to `status` is enough to return `` `status` and `is_error` cannot be sent together ``. Keep `status`, using `"failed"` for a failure. Where an SDK helper inserts `is_error`, skip the helper and build the `tool_result` block yourself.

**"The wait tool's calls need no reply."** A wait call must be answered like any other. The message right after Claude's response answers every call in that response, ahead of other content. Otherwise the API returns `` `tool_use` ids were found without `tool_result` blocks immediately after ``, and the unanswered call can be the wait call in the last response.

**"Validation only concerns the first result."** Most of the errors that apply to tool results apply to late results as well, so check those blocks just as carefully.